A computer science student retypes a callback from a Zoom header into his own class, renames an argument to something he likes better, and drops a keyword that seemed unnecessary. The build breaks, and he wonders which edit caused it.

According to the Zoom plugin's build-errors guide for the Zoom Windows SDK, in Anthropic's knowledge-work-plugins repository, the rename is harmless. Parameter names don't matter when overriding an SDK interface method, but parameter types must match the base class exactly, and `const` qualifiers must match too. Take this `IMeetingServiceEvent` override:

```cpp
void onMeetingTopicChanged(const zchar_t* sTopic) override;
```

He may call `sTopic` anything, but removing `const` or changing `zchar_t*` makes the signature differ from the base class. A mismatch like that is one cause of error C3668, "method with override specifier 'override' did not override any base class methods".